**So Descript's Underlord is meant to work with you back and forth, not just produce a finished video in one go. Have I got that right?**

Yes. Descript's philosophy is that Underlord, its Claude-powered agent, should be a "co-editor to assist in creation, rather than a tool that can one-shot to a final result." The user stays in control while Underlord takes on the tedious work. For example, a user might ask, "Can you highlight parts of the script where an infographic might help me deliver my point?" and then review the suggestions, pushing back on the ones they disagree with. Aleks Mistratov, Descript's Head of AI Product, said: "Those types of collaborative workflows were impossible with one-shotting and workflows, and are far more possible now with the agent."